**Q: I've seen roster entries written as strings and as objects. Do all entries in `multiagent.agents` have to use the same format?**

They can be mixed. The roster of a Claude Managed Agents coordinator (beta header `managed-agents-2026-04-01`) can combine three forms in one array:

```python
"agents": [
    "agent_01Res...",                                         # specialist, by ID
    {"type": "agent", "id": "agent_01Aud...", "version": 3},  # specialist with a version
    {"type": "advisor", "model": "claude-opus-5-5"},          # advisor
]
```

A plain string is the agent ID of a specialist. The `"type": "agent"` object names a specialist together with a version. The `"type": "advisor"` object names a model, not an agent, and gives the primary thread a stronger model to consult mid-turn. Only one advisor entry is allowed per roster. In the Python SDK, the typed roster shape requires `anthropic>=0.121.0`.